**`query()` in the Python Claude Agent SDK**

`query()` from `claude_agent_sdk` runs an agent and yields messages that you read with `async for`. It takes a `prompt` and a `ClaudeAgentOptions` object. The final result is detected with `isinstance(message, ResultMessage)`. Save `message.session_id` for resumption, and check that `message.total_cost_usd is not None` before printing it, because Python types that field as optional. A single-shot call raises after an error result, so the loop sits in a try block.

```python
import asyncio
from claude_agent_sdk import query, ClaudeAgentOptions, ResultMessage


async def run_agent():
    session_id = None
    try:
        async for message in query(
            prompt="Find and fix the bug causing test failures in the auth module",
            options=ClaudeAgentOptions(max_turns=30),
        ):
            if isinstance(message, ResultMessage):
                session_id = message.session_id
                if message.total_cost_usd is not None:
                    print(f"Cost: ${message.total_cost_usd:.4f}")
    except Exception as error:
        print(f"Session ended with an error: {error}")


asyncio.run(run_agent())
```